To know which security fixes come first and what a prospective enterprise buyer's compliance review will take, a founder can ask Claude for two deliverables. One is a prioritized sequence for security remediation. The other lists the documentation and controls needed to satisfy that review. Claude's input is the output of a Claude Code security and compliance scan, run against the frameworks the startup's target market requires. Anthropic's Founder's Playbook sets this out as the security exercise in its Launch stage chapter.